The General Project Policies are the governing text for licensing and intellectual property in the Model Context Protocol (MCP) project. Under them, contributions of code and contributions to the specification are made under the Apache License 2.0, while other documentation is contributed under CC-BY-4.0. The MCP project requires no copyright assignment for these contributions.